The Bitmovin plugin for Claude lists six included skills:

- `bitmovin`
- `bitmovin-encoding-live`
- `bitmovin-encoding-vod`
- `bitmovin-observability-ad-report`
- `bitmovin-observability-collector-integration`
- `bitmovin-observability-root-cause-analysis`

The first is the hub skill for Bitmovin video infrastructure. Two skills deal with encoding, one for live and one for VOD (video on demand), and three carry the observability prefix and deal with ad reports, collector integration and root-cause analysis.